**Q: I fixed a bug in some hand-written code in anthropic-sdk-typescript, then spotted nearly the same logic elsewhere. My guess is that I should fix those copies now instead of in a follow-up. Correct?**

Correct. The repository's contributor guide, CLAUDE.md, notes that much of the hand-written logic exists more than once, for example once for each way to send the same request. A fix to one copy goes to the others in the same PR. The guide also states a preference about design: sharing the logic through an internal helper beats keeping copies in step.